**Lena by Extuitive: an overview**

Lena is a plugin made by Extuitive and listed in the Claude marketplace at claude.com/marketplace/plugins/extuitive. Its listing describes it as the AI connector for performance marketers and creative strategists who run paid social advertising on Meta, meaning Facebook and Instagram. It covers three kinds of work in one conversation: managing ad accounts, launching campaigns and understanding creative. Here "creative" means the images and videos that make up an ad.

For launching, the listing's headline says users can bulk-upload ad creative and build campaigns from their AI agent. It attaches a condition that matters to anyone handing this work to an agent: every ad lands paused, ready to review. A newly built ad therefore starts in a paused state rather than running.

Account management covers what already exists in Meta. Through Lena, a marketer can list and update campaigns, ad sets and ads, manage audiences, and check ad identities and account setup. According to the listing, this happens without opening Ads Manager.

The third area is what the listing calls creative intelligence. Lena indexes every image and video in the user's library, and the index includes both files that were uploaded and creatives already running in the user's ad accounts. Three ways of finding material follow from that index. A user can search by what a creative shows or says, find look-alikes of a winning creative, or filter by visual tags.